**Q: Federation variables are just identity metadata, aren't they? I figured `ANTHROPIC_ORGANIZATION_ID` and friends could stay in my shell while `ant` talks to Google Cloud.**

They can't stay. Anthropic's Workload Identity Federation variables outrank the `ant` CLI's settings for Claude Models on Google Cloud (Anthropic managed), so clear all five before you start:

```bash
unset ANTHROPIC_FEDERATION_RULE_ID ANTHROPIC_ORGANIZATION_ID \
  ANTHROPIC_SERVICE_ACCOUNT_ID ANTHROPIC_IDENTITY_TOKEN \
  ANTHROPIC_IDENTITY_TOKEN_FILE
ant auth status
```

The status output should name `Google Cloud` as the active credential. These five aren't the only settings that take priority: `ANTHROPIC_API_KEY`, `ANTHROPIC_AUTH_TOKEN`, `ANTHROPIC_PROFILE` and the flags `--profile`, `--api-key-stdin` and `--auth-token-stdin` do too. Use the latest `ant` (1.43.0 or later) for this platform.